Publishing or reading an artifact from Claude Code requires the session to have a usable claude.ai login. Signing in with the "Anthropic Console account" option doesn't meet that need, because it supplies no claude.ai credentials. The option to pick after running `/login` is **Claude account with subscription**. When a session lacks such a login, Claude Code refuses the publish or read with the error `Artifacts need a claude.ai login`.